A contributor whose Specification Enhancement Proposal (SEP) for the Model Context Protocol (MCP) runs against one of the protocol's stated values is expected to say so openly and make the case for why. The values in question are the MCP design principles, such as "stability over velocity," and Core Maintainers refer to them in their decisions to accept or reject SEPs.